**An event needs a title and times, but guests and repeats can be skipped**

A Python tool for Claude expresses that rule in its signature. Must-have values are plain typed parameters, and skippable ones get a `None` default:

```python
title: str,
start: str,
end: str,
attendees: list[str] | None = None,
recurrence: dict | None = None,
```

A bare `str` or `dict` says little about format, so the docstring's `Args:` part explains that times use ISO 8601 and that `recurrence` holds `frequency` (daily, weekly, monthly) and `count`. These are the parameters of the example `create_calendar_event` function, decorated with `@beta_tool` for the Anthropic Python SDK's beta tool runner.